**Are Claude's connected apps desktop only? I mostly use my phone.**

They aren't limited to desktop. Connected apps, meaning services like AllTrails or Instacart that you link to Claude so it can use them for you, are available in three places: Claude, Claude Desktop, and Claude for iOS/Android. Your phone is therefore covered whether it runs iOS or Android. One caveat applies to phones: installing an app on mobile is currently in beta. The beta label is attached to the installation step on mobile, so keep that in mind if you plan to add a new app from your iPhone or Android device.